A junior investment banker is preparing a pitch and needs to know who has been buying whom in one sector lately.

The Industry Transaction Summaries skill in the S&P Global Plugin covers that request. It summarizes recent M&A (mergers and acquisitions) and deal activity within a sector or for a specific company, drawing on S&P Capital IQ transaction data. The plugin's README, in the `anthropics/financial-services` GitHub repository, describes the skill as useful for market mapping, pitch preparation and competitive intelligence, and offers this example prompt:

```
Summarize recent transactions in the data infrastructure space
```

She can name her own sector, or a single company. An S&P Global LLM-ready API subscription is required, and the README tells users to always verify LLM-generated outputs for correctness.